An internal Model Context Protocol (MCP) host may present a certificate signed by your own certificate authority. With self-hosted Claude Managed Agents, trust comes before the allowlist in that case: the server receives the authority's certificate, and only then do you allow the host and apply the change. The certificate to hand over is the authority's, stored in a file named `ca.pem`.